Ines is finishing a Model Context Protocol (MCP) proposal in her Working Group's fork. It has no number yet, and she is tempted to pick an unused one and queue the fork link for formal review.

SEP-3398, the MCP release cycle proposal accepted 2026-10-14, sets a different order. Before queue submission for formal review, a canonical SEP PR must exist in the main MCP repository, whether a Working Group (WG) or the Core Maintainer group sponsors the proposal. She uses a placeholder number until that PR supplies the SEP number, following SEP-1850.

Because hers is WG-sponsored, the PR links to the WG review and approval. Proposals sponsored by the Core Maintainer group may start directly in the main repository. In either case, the PR records the sponsoring group's decision and the consultation with affected WGs.